**Q: I'm writing a loader for the k12-teacher-skills rubric files. What format and columns should I expect?**

Every rubric in the `evals` directory of the GitHub repository anthropics/k12-teacher-skills is a CSV with six fields:

- `ID`: a unique criterion identifier, such as `P1` or `R3`.
- `Bucket`: the top-level category, one of `P`, `R`, `O` or `M`.
- `Criterion`: a short name for the criterion.
- `What pass requires`: the specific, scoreable condition that constitutes a pass.
- `Notes`: the rationale or design notes.
- `Conditional`: when non-empty, the condition under which the criterion applies, such as `K-5` or `ELA-Gr8+`.

Your loader should allow `Conditional` to be empty, since it restricts a criterion only when it holds a value.